On his MacBook, a data analyst asks Claude Code to pull a helper repository into a new folder of his project. The sandboxed `git clone` stops with `Operation not permitted`.

On macOS this failure can occur while `sandbox.allowNewRepositories` is `false`, which is the default. On Claude Code v2.1.346 or later, he can permit the clone by adding this to `~/.claude/settings.json` (managed settings also work):

```json
{
  "sandbox": {
    "enabled": true,
    "allowNewRepositories": true
  }
}
```

Sandboxed commands can then clone or create a repository in a new folder up to two levels inside the working directory, for instance `vendor/lib`. A destination whose path starts with a dot, like `.build/lib`, remains blocked. The analyst should know before saving the file that this key weakens the sandbox.